An operations analyst setting up quoting tools for his plant asks how long an unanswered price request should wait before someone is reminded of it, and what happens if nobody sets a number.

For the customer-inquiry-intake skill in the Claude for Manufacturing plugin, the staleness interval is resolved in a fixed order. The skill first uses `MFG_RFQ_STALE_DAYS`. Failing that, it uses the *RFQ stale after* line in the plant's profile. If neither is present, it uses 5 business days, and that figure must be stated as the default, not plant-set.

The analyst can therefore set either value, or leave both empty and still have inquiries flagged. The skill insists that there is always an interval, because an unconfigured plant whose inquiries never go stale ends up with the unbid book that the rule exists to prevent.